A principal investigator has two items on his desk. One participant was hospitalized with a complication already listed among the drug's known risks. Another had a visit done out of sequence, with no added risk and no effect on that person's rights. He wonders whether either counts as a new, surprising risk.

According to the clinical-trial-protocol skill in Anthropic's anthropics/healthcare repository, neither is an unanticipated problem (UP). An individual serious adverse event (SAE) that is expected and consistent with known risks is just an SAE, not a UP. A protocol deviation that neither increases risk nor affects participant rights is also excluded. This matches the skill's definition, under which a UP must be unexpected, related or possibly related to the research, and suggest greater risk than previously known. A deviation that does increase risk to participants, by contrast, appears among the skill's examples of UPs.